Rewording the system prompt was the first thing a game studio's tools programmer tried. Her bot kicks off slow level builds, keeps talking to designers, and reports the outcome later, but some turns ended in `` `tool_result` blocks must come before other content `` and she assumed Claude was confused.

Claude never saw those turns. The error is a 400 `invalid_request_error`, which the Claude Messages API returns before it calls Claude, so the repair belongs in the request. Her bot uses async tools: a build call gets a running result (`status: "running"`) and then a late result, another `tool_result` for the same call. The error means that text or an image precedes the late result in `messages`, and the results need to go first.

Batch processing doesn't support async tools. There, a request with the wait tool or a `status` field ends with an `errored` result instead of a 400.